A university lab runs an old in-house sign-in server. Dmitri, the lab's systems engineer, wants researchers to reach an instrument-booking MCP server from Claude Desktop on 3P, but the sign-in server publishes no `.well-known` discovery document, the file that normally describes a provider's OAuth endpoints.

For exactly this case, a remote entry in `managedMcpServers` that uses **Bring your own client** OAuth (`oauth.mode` `byo`) accepts the two endpoints written out by hand: `oauth.authorizationUrl` and `oauth.tokenUrl`. They must be set together, and they require `oauth.clientId`, the client ID from the identity provider's app registration.

```json
"oauth": {
  "mode": "byo",
  "clientId": "<client-id>",
  "authorizationUrl": "https://sso.example.edu/authorize",
  "tokenUrl": "https://sso.example.edu/token"
}
```

These two keys are meant only for identity providers that lack a discovery document. If the lab later moves to a provider that serves one, Dmitri has no use for them.